After reading about agents that Anthropic hosts, Priya spent half an hour searching PyPI for a dedicated client library and found nothing. She was about to write her own HTTP wrapper.

No such library exists, because none is needed. Claude Managed Agents (CMA) is a hosted REST API with no separate "CMA SDK". Anthropic runs the agent loop and the sandbox, and developers drive the service through the beta surface of the standard Anthropic SDK. In Python, Priya installs `anthropic` (the Claude Cookbook's MongoDB Atlas example uses `anthropic>=2.0.0`) and works with three namespaces: `client.beta.agents` to create agents, `client.beta.sessions` to create sessions, and `client.beta.sessions.events` to send and stream events.

```python
from anthropic import Anthropic

client = Anthropic()
# client.beta.agents.create(...)
# client.beta.sessions.create(...)
# client.beta.sessions.events.stream(...)
```

The `claude-agent-sdk` package is a different product and is not the CMA client.